More than the MCP endpoint becomes reachable when you connect an internal service to Claude Enterprise through an MCP tunnel. If the same host and port also serve other paths, all of them are exposed, and each should demand authentication. Only an OAuth metadata, token or registration endpoint can stay open there. This exposure comes from the route, along which the tunnel's proxy forwards requests to a Model Context Protocol (MCP) server: it covers every path on its internal host and port.